**Q: Do I have to ask Claude Tag for meeting prep every single morning? That seems like it defeats the purpose.**

No. Set up a routine, which is a standing request that Claude Tag repeats on a schedule. In your direct message (DM) with Claude, say once when it should post and what it should include. An example would be: "Every morning, post a prep note for each meeting on my calendar that day."

From then on, Claude posts the prep notes each morning without another prompt. The routine keeps running until you change it or stop it. You change it by describing the change in the same DM, and you stop it by naming it.